**Spotting API requests that failed even after retrying**

An administrator who monitors Claude Code through OpenTelemetry may want to isolate the API requests that were retried and never succeeded. Claude Code marks this outcome with a single dedicated record, sent together with the last `api_error` event of the request. Its trigger is a failure that follows more than one attempt. The name to query for in the logs backend is `claude_code.api_retries_exhausted`.